**Walkthrough: answering a customer who asks for their EFS records**

A platform on Claude Platform offers Enterprise Frontier Safeguards (EFS) and holds the bucket for a customer, Northwind. Northwind asks to see its Safety Cases and any Access Transparency records about its traffic.

The reviewer first polls Safety Cases with the `user_profile_id` query parameter set to Northwind's user profile ID, and gets two results. Because that filter sometimes leaves a case out, she lists again with no filter and matches `transcripts[].user_profile_id` (`Transcripts[].UserProfileID` in C# and Go). A third case turns up.

One case names Northwind's profile yet lists five messages. She looks each message ID up in the platform's own log of message IDs and finds that two belong to a different customer. Those two are removed, leaving only what the platform sent with Northwind's profile.

Access Transparency records come next. Northwind has none of its own to consult, because they are delivered to the platform's Compliance API Activity Feed and not straight to customers. She finds three records in the feed:

| Record | Fields present | Outcome |
| --- | --- | --- |
| A | `user_profile_id` | The value is Northwind's profile ID. |
| B | `resource_details.id` only | This is a message ID, and the log ties it to Northwind. |
| C | neither | No customer is named. |

Northwind also asks about access records for its Sealed Safety Data. The reviewer explains that none exist: Claude Platform does not currently produce an Access Transparency record for safety data in a bucket.